**Claude Platform 101**

Claude Platform 101 is a course on Claude Academy. It teaches how to build on the Claude Platform beginning with the very first API call, with the aim that Claude can become part of the learner's product. The course consists of 13 lessons and 1 quiz, and its listed length is about 1.5 hours. It is one of the three courses that Claude Academy places under "Start here" for Claude Platform.